**`--accept-command <sha256>` for Claude Code plugin commands**

`--accept-command <sha256>` is a flag that Claude Code 2.1.271 (September 14, 2026) added to `claude plugin install` and `claude plugin update`. It accepted exactly the command that an earlier run with `--json` had displayed. The flag was introduced for use instead of `-y`, so the acceptance was tied to the specific command that the `--json` run showed.

```
--accept-command <sha256>
```